**Mixing shell, file editing and desktop control**

Consider a task where Claude should edit a configuration file, run a command, and then check the result in a desktop application. That calls for the text editor tool, the bash tool and the computer use tool together, perhaps with a custom tool for your own backend as well. To offer them all in one Claude API request, place each definition alongside the `computer_toolset_20260801` entry in a single array, the request's `tools`.